A hand-rolled loop in a film festival's submissions system tries to fetch the team's uploaded press kits one batch at a time. The Ruby code tracks its own position, and the volunteer who maintains it would like to throw that bookkeeping away.

The Files API in the Anthropic Ruby SDK already covers the job. Its `client.files.list` method supports `auto_paging_each`, which iterates over the listed files across pages, so a single block sees them one after another. Like the rest of `client.files`, it is out of beta, takes no beta header, and requires SDK 1.64.0 or later.

```ruby
client.files.list.auto_paging_each do |file|
  p file
end
```

The volunteer replaces the custom loop with this block. The same `client.files` object also offers `retrieve_metadata` and `delete`, along with `upload` and `download`.